**The rate limit headers on a Claude API response**

Claude API responses carry headers that report the rate limit being enforced, the current usage against it, and when it resets. Most of these headers come in sets of three. The `-limit` header gives the maximum allowed within any rate limit period. The `-remaining` header gives what is left before the caller is rate limited. The `-reset` header gives the time, in RFC 3339 format, when the limit is fully replenished.

One set counts requests: `anthropic-ratelimit-requests-limit`, `anthropic-ratelimit-requests-remaining` and `anthropic-ratelimit-requests-reset`.

Two sets count tokens by direction. Input tokens appear in `anthropic-ratelimit-input-tokens-limit`, `anthropic-ratelimit-input-tokens-remaining` and `anthropic-ratelimit-input-tokens-reset`. Output tokens appear in `anthropic-ratelimit-output-tokens-limit`, `anthropic-ratelimit-output-tokens-remaining` and `anthropic-ratelimit-output-tokens-reset`. The remaining token counts are rounded to the nearest thousand, so they are approximate.

A fourth set names no direction: `anthropic-ratelimit-tokens-limit`, `anthropic-ratelimit-tokens-remaining` and `anthropic-ratelimit-tokens-reset`. It displays whichever limit is most restrictive at the moment. When a workspace's per-minute token limit has been exceeded, for example, these headers hold the workspace's values. When workspace limits do not apply, they return the total tokens remaining, and the total is input tokens plus output tokens. The remaining value is again rounded to the nearest thousand.

Two further sets exist for Priority Tier only, and their names start with `anthropic-priority-`. They are `anthropic-priority-input-tokens-limit`, `anthropic-priority-input-tokens-remaining` and `anthropic-priority-input-tokens-reset`, along with `anthropic-priority-output-tokens-limit`, `anthropic-priority-output-tokens-remaining` and `anthropic-priority-output-tokens-reset`. They follow the same pattern for Priority Tier tokens: the maximum within any rate limit period, the remainder rounded to the nearest thousand, and an RFC 3339 time for full replenishment.